A user of a patent landscape tool presses Cancel on a long analysis. The request succeeds with no error, yet the analysis never shows as cancelled, and the developer suspects a lost event.

The session's state at that moment is the thing to check. The analysis runs in Claude Managed Agents (beta) as an outcome, a deliverable defined by a `user.define_outcome` event and graded against a rubric, and Cancel sends `user.interrupt`. Normally that event marks the outcome `result: "interrupted"` and leaves the session `idle`. When the session is paused at its session budget (`budget_reached`), the interrupt is accepted and ignored, and the current outcome stays active.

An error-free response therefore does not prove the outcome ended. The app should show the analysis as cancelled only after it sees a `span.outcome_evaluation_end` event with the `interrupted` result.